Lovable reached $40M in annual recurring revenue (ARR) in under six months, according to Anthropic's article "Building AI agents for startups," dated November 3, 2025. The platform let both non-engineers and developers build production-ready web applications through natural conversation with Claude, 20x faster than traditional coding. Anthropic reported that Lovable served over one million active users monthly.